**Renewing an integration used by a cloud session**

Rafael, a freelance web developer, runs Claude Code in a cloud session, and the task depends on an integration he connected weeks ago on claude.ai. The integration now asks for authorization again, and he starts hunting inside the session for somewhere to log in.

The fix lives on claude.ai. The integration is a connector, an outside tool that Claude reaches through the Model Context Protocol (MCP). A connector delivered to a Claude Code cloud session uses the authorization Rafael granted in claude.ai. When it needs authorizing again, he goes to this page and reconnects it:

```text
https://claude.ai/customize/connectors
```

That differs from an ordinary OAuth 2.0 server on HTTP or SSE, where he would sign in with `/mcp` in an interactive session or with `claude mcp login <name>` in his shell.